Before his credentials arrive, Lukas, a backend developer at a travel agency, wants to build a mock server so he can test the code that reads a telemetry destination's workspaces. He needs realistic field names.

The example 200 response of the Claude API's List Telemetry Destination Workspaces endpoint, in the beta organization API, gives him a fixture:

```json
{
  "data": [
    {
      "created_at": "2019-12-27T18:11:19.117Z",
      "telemetry_destination_id": "telemetry_destination_id",
      "type": "telemetry_destination_workspace",
      "workspace_id": "workspace_id"
    }
  ],
  "next_page": "next_page"
}
```

In this example, an entry in `data` carries four fields: the timestamp `created_at`, the destination's identifier in `telemetry_destination_id`, `type` set to `"telemetry_destination_workspace"`, and `workspace_id`. Lukas can copy the entry several times with different workspace values, ordered newest first like the real endpoint, and set `next_page` to null to imitate the last page.